`preserved-thinking-migration` is a subcommand of the `claude-api` Agent Skill, part of what the skill offers for the Messages API. Its target is edits to conversation history that invalidate `thinking` blocks. The subcommand does three things with those edits: it finds them, measures them and fixes them. To run it, type:

```text
/claude-api preserved-thinking-migration
```